# Chat tags in the Compliance API

In Claude Enterprise organizations that are eligible for tags, users can label a claude.ai chat with tags, as long as the chat isn't in a project. A cost code is the typical case. The Compliance API reports these labels in a `tags` object from two endpoints, List chats and Get chat messages. Both need a Compliance Access Key with the `read:compliance_user_data` scope. The object pairs each tag key with the value it has now:

```json
{"cost_code": "CC-4410"}
```

Code that reads the field can rely on getting an object, because `tags` is never `null`. An untagged chat has `{}`, and so do chats in cases such as these:

- The chat has been deleted, so its `deleted_at` is set.
- The organization that owns the chat isn't eligible for tags.
- The chat is in a project. The project's tags never appear in this field, and the chat's own tags come back if it leaves the project.

Since the object holds current values, following changes over time takes a second data source. Editing a tag might leave the chat's `updated_at` timestamp untouched, so an export refreshed by that timestamp can overlook the edit. The Activity Feed records tag changes as the `claude_chat_tags_updated` activity, which has two limits. First, it names the changed tag keys only by ID, with the prefix `tkey_`, and contains neither the key's text nor any value. To turn an ID into text, get the tag key by its ID with an Enterprise Admin API key that has the `read:project_tags` scope. Second, moving a chat into a project or out of one doesn't record the activity, although `tags` is `{}` inside a project and holds the chat's own tags outside one.